**Decision guide: which way to change a Claude Slides deck**

A deck made with Claude Slides sits beside your conversation with Claude, and there are three ways to change it. Changes save as you make them in all three, so there is no Save button to look for.

| The change you want | Method |
|---|---|
| A quick fix you can make yourself | Edit by hand |
| One part of one slide, done by Claude | Leave a comment |
| Several slides, their order, or the whole deck's look | Ask in the conversation |

**Edit by hand** when you know exactly what should change. The controls work as in PowerPoint or Keynote: click to select, double-click text to retype it, and drag to move or resize. The toolbar adds text, images, tables and shapes. Properties shows the settings for whatever is selected, such as font and color.

**Leave a comment** when you want Claude to rework a specific chart or block of text. Turn on comments, click the chart or text, and write your request. Keep Send to Claude checked, then post. Claude makes the change and replies in the comment thread. This method requires edit access to the deck.

**Ask in the conversation** when the change reaches beyond one element. Name the slides you mean by number or title, because Claude is designed to change only those. A request such as "Cut this to a five-slide version for the executive summary, and move the risks slide ahead of the timeline" belongs here, since it affects both the length and the order of the deck.